An e-bike rental firm stores its support guidance as short files that Claude saved earlier. The developer's handler can fetch the text, and the remaining task is a small formatting function for the reply.

The memory tool's example from Anthropic shows what a file view returns. After Claude calls `view` on a file path, the application sends a `tool_result` whose `content` reads:

```text
"Here's the content of /memories/customer_service_guidelines.xml with line numbers:\n     1\t<guidelines>\n     2\t<addressing_customers>\n..."
```

The function therefore has two steps. It writes a header line that names the file's path and announces line numbers. Then, for every line in the file, it emits the line number padded on the left with spaces, a tab character, and the original text. Because the memory tool is client-side, this string is assembled by the rental firm's own code before it goes back to Claude.